A scripting assistant inside a game editor follows the developer between project folders. Each time the folder changes, its code finds the old path in the transcript and overwrites it so that only the current one is visible.

Overwriting is an edit, and on Claude Fable 5.2 preserved thinking invalidates every `thinking` block after an edit, because the Claude API checks each block against the conversation that produced it.

Session facts such as the working directory are announced once, in the first user turn or in a `role: "system"` message appended after it. From then on only deltas are sent, each as a new appended message saying what changed. After a user message, for example:

```json
{"role": "system", "content": "Primary working directory: /repo/worktrees/x (was /repo)"}
```

The original announcement stays in the history exactly as sent. A plain system message needs no beta on Claude Fable 5.2.